A developer fresh from a codebase where every line carried an explanation has written a helper for the Anthropic SDK for Go. Above the unexported function sits a five-line note, and inside it a remark repeats in English what the next statement already says. He assumes extra commentary can do no harm in review.

The `REVIEW.md` file in anthropics/anthropic-sdk-go treats both as issues to report as Important, the label it uses alongside functional bugs. One trigger is a comment that restates the code. The other is a comment that runs past three lines on a symbol that is not public. His inline remark meets the first, so it should go. His five-line note meets the second, because the helper is not public, so it should be cut to three lines or fewer.